Frontend contractor Ye-jin spent an afternoon having Claude restyle a checkout page remotely, with several local commits along the way. Days later the chat is intact but the changes have vanished.

Unpushed commits and file edits are not restored when the VM of a Claude Code cloud session is reclaimed. In an Anthropic-hosted environment, that can happen after the VM pauses from inactivity, and it happens to active sessions too, at most 30 days after the VM was created. Reopening the session from claude.ai/code brings back the conversation history on a fresh VM, but not work that existed only on the old one. In a session that can push to a repository, the safeguard is to ask Claude to commit and push as it goes. Ye-jin now opens such tasks with "commit and push after each finished step."